**Q: First four steps of the scientific-problem-selection skill: what do they produce, and how long does each take?**

A: In the nine-skill framework of this Bio-Research plugin skill from Anthropic, the first four are:

- **Skill 1, Intuition Pumps,** generates high-quality research ideas and produces a Problem Ideation Document in about 1 week.
- **Skill 2, Risk Assessment,** identifies and manages project risks, yielding a Risk Assessment Matrix in 3-5 days.
- **Skill 3, Optimization Function,** defines success metrics in an Impact Assessment Document, which takes 2-3 days.
- **Skill 4, Parameter Strategy,** decides what to fix versus keep flexible and results in a Parameter Strategy Document, also in 2-3 days.